Removing an MCP server from an organization leaves a record in the Claude Compliance API activity feed, which GET `/v1/compliance/activities` lists for the authenticated tenant. The record says which server was taken out through its `mcp_server_name` and `mcp_server_id` fields. The object for this removal is `McpServerDeleted`, with the type value `mcp_server_deleted`.